Proving that a Claude API cost change saved money in production takes a like-for-like comparison made once cutover is done. The before and after figures must come from one API at one bucket width, with each end of the range on a bucket boundary. The `ending_at` value must be no later than a `data_refreshed_at` already observed. If other workloads share the API key, the traffic may not be attributable, and the check is then unavailable. Where those conditions hold, the confirmation is read from the usage and cost reports.